**`cache_control={"type": "ephemeral"}` as a request-level argument**

`cache_control`, when passed directly to `client.messages.create(...)` in the Anthropic Python SDK, enables automatic caching. The Claude API then caches the last cacheable block of the request. Of the ways to use prompt caching, which lowers the cost of context that is sent again, this one is the simplest.

```python
response = client.messages.create(
    model="claude-opus-5-6",
    max_tokens=16000,
    cache_control={"type": "ephemeral"},
    system=large_document_text,
    messages=[{"role": "user", "content": "Summarize the key points"}]
)
```